`compact_20260112` is the strategy that turns on threshold compaction (beta) in the Claude Messages API. Threshold compaction automatically summarizes older context once input reaches a token threshold. It is opt-in: a request enables it by including the strategy in `context_management.edits`. By default, compaction starts at 150,000 input tokens. In the Python SDK, the argument to `client.beta.messages.create` looks like this, used together with `betas=["compact-2026-01-12"]`:

```python
context_management={"edits": [{"type": "compact_20260112"}]}
```